**Allowing WSL Code sessions on managed devices**

On a managed device in a third-party Claude Desktop deployment, Code sessions inside WSL (Windows Subsystem for Linux) remained blocked unless an administrator set one key to `false` machine-wide. An unset value kept the block in place. The key was `disableWslSessions`, which v4.23118.0 added on 2026-11-05 and which was accepted only in an MDM profile.